**`end_turn` in a Claude API structured outputs response**

`end_turn` is the `stop_reason` value to look for before parsing. Structured outputs is the Claude Messages API feature that takes a JSON schema in `output_config.format` and returns a response that follows it. When the stop reason is `end_turn`, the JSON is in the last `text` block of the response. Under any other stop reason, the JSON can be missing or incomplete.